**I'm new to MCP and learn best from real messages. What does a complete request for a prompt look like on the wire?**

Here is a full `prompts/get` request for Model Context Protocol (MCP) version 2026-07-28. It asks the server for a prompt named `code_review` and supplies one templating argument, `code`.

```json
{
  "jsonrpc": "2.0",
  "id": "get-prompt-example",
  "method": "prompts/get",
  "params": {
    "_meta": {
      "io.modelcontextprotocol/protocolVersion": "2026-07-28",
      "io.modelcontextprotocol/clientInfo": {
        "name": "ExampleClient",
        "version": "1.0.0"
      },
      "io.modelcontextprotocol/clientCapabilities": {}
    },
    "name": "code_review",
    "arguments": {
      "code": "def hello():\n    print('world')"
    }
  }
}
```

The `_meta` object sits inside `params`. In this message it holds the protocol version, the client's name and version (`ExampleClient`, `1.0.0`), and an empty client capabilities object. The `name` and `arguments` fields are siblings of `_meta`.